On Claude Platform, a daily check by Anthropic refreshes the stored check result for your own Amazon S3 bucket in the Enterprise Frontier Safeguards beta, provided the check reaches a result; otherwise the old values remain. Two other moments also write the result: the bucket's activation, and its passing Anthropic's check ahead of being attached as `safeguards_storage`. The Admin API exposes what these events record as `healthy` (pass or fail) and `last_checked_at` (the time).